"Ship Code Faster with Claude Code on Vertex AI", a webinar on Anthropic's claude.com site, was offered as a pre-recorded event. Its listing described it as "a rebroadcast of our April 2 session". Although the presentation itself had been recorded earlier, the listing said that Anthropic team members would be present in the chat live to answer viewers' questions during the rebroadcast.